Ticket sales at a community theatre run on a Java back end, and the volunteer who maintains it wants Claude to check seat availability by calling the system's own lookup code. A friend recommends building the whole assistant on the Agent SDK, so the volunteer goes looking for its Java edition.

No such edition exists for now: the Agent SDK is not yet available for Java. What fits this project is the Claude API Java SDK. It supports the Claude API, and it supports tool use, in which Claude calls functions that the application supplies, through annotated classes. Tool use with annotated classes is a beta capability in the Java SDK.

The volunteer therefore keeps the back end in Java, sends requests to Claude through the Claude API Java SDK, and defines the seat lookup as an annotated Java class, bearing its beta status in mind.